A weekly sales digest written by Claude keeps landing in a shared channel, but the person who set it up moved to another team months ago and nobody can explain an odd figure in it. The digest is a scheduled task, a saved prompt that Claude runs on a schedule, and the habit that addresses this gap in Claude Academy's rollout playbook is reassignment.

Every quarter, and every time a champion (a department's adoption lead) moves teams, the admin asks who now owns each plugin and each scheduled task, then moves that ownership on purpose. The same review adjusts Claude's share of the work. Where the output has earned it, the admin widens what Claude runs on its own; where it has not, the task goes back to a person. The split drawn at pilot is a starting point that gets redrawn as evidence arrives.